Daniel, a data engineer, is puzzled. His approval script prints JSON containing `permissionDecision: "allow"`, yet Claude Code keeps refusing the tool call. A cleanup step at the end of the script makes it exit with code 1.

The script is a command hook on `PreToolUse`, run before each matching tool call, and he set `"onFailure": "block"` on it (Claude Code v2.1.295 or later) so that failures stop the action. For that field, a command hook has failed whenever it exits with a code other than 0 or 2, and printing JSON that allows the action doesn't rescue it. A hook that can't start at all, for example because its script or executable doesn't exist, has failed too.

Daniel's fix is to make the script exit 0 whenever it returns a JSON decision, and to keep exit 2 for deliberate blocks.